Trimming old turns from the front of a conversation can leave an `assistant` reply in first position, and the Claude API answers such a request with HTTP 400. The API expects a conversation to start from the user's side. Code that builds or shortens history should therefore confirm, before sending, that the first element of `messages` has the role `user` and not `assistant`.